**From task to method in the Zoom Video SDK for Web**

Each everyday task takes two steps: get an object from `client` (the singleton `VideoClient`), then call a method on it. The Zoom plugin for Claude maps them this way in its navigation guide. Starting the camera, muting, attaching video and sharing the screen all pass through `client.getMediaStream()`. Sending a chat message passes through `client.getChatClient()`, and starting a recording through `client.getRecordingClient()`.

```
Start your camera    client.getMediaStream() → stream.startVideo()
Mute audio           client.getMediaStream() → stream.muteAudio()
Attach video         client.getMediaStream() → stream.attachVideo(userId, quality)
Send chat message    client.getChatClient() → chatClient.send(message)
Start screen share   client.getMediaStream() → stream.startShareScreen(canvas)
Start recording      client.getRecordingClient() → recordingClient.startCloudRecording()
```